**Q: I thought an MCP server's tool list was fixed once you connected. Could it really change mid-session?**

It could. SEP-2567, the Model Context Protocol (MCP) proposal created on 2026-03-11, notes that under session-based MCP, `tools/list`, `resources/list` and `prompts/list` could legally return different results over a session's lifetime. Its example is a database server that exposes a `connect_database` tool. Once that tool was called, `query` and `list_tables` could appear in subsequent `tools/list` results. SEP-2567 calls these mutable list endpoints and addresses them directly: with sessions removed, list endpoints become cacheable across what used to be session boundaries. The proposal is a Final, historical record, so check the current MCP specification for present requirements.